**Attach Bundle and List Bundle Targets as sources of `target_id`**

Attach Bundle and List Bundle Targets are the Claude Tag endpoints of the Claude API that return a Bundle Target's identifier. That identifier starts with `btgt_` and names one Bundle attached to one Slack channel or workspace. It is the value to pass as the `target_id` path parameter when calling the beta endpoint Get Bundle Target.